# The report spec in the report-builder skill

Anthropic's Small Business plugin, published in the GitHub repository anthropics/knowledge-work-plugins, includes a skill called report-builder. Before it pulls any data, the skill resolves every report to a fixed structure called a report spec. The spec is the thing that gets saved, and it is what makes a report repeatable.

The format looks like this:

```
Report name:  <short, owner-recognizable>
Cadence:      one-off | weekly | monthly | quarterly
Period:       <the window each run covers>
Comparison:   <prior period | same period last year | target | none>
Grouping:     <dimension, or none>

Metrics:
  <name>  =  <formula>  [source]
  <name>  =  <formula>  [source]

Sources:      <connectors used, or "uploaded file">
Notes:        <anything the owner clarified>
```

Eight fields make up a spec. Report name is short and recognizable to the business owner. Cadence says how often the report runs and takes one of four values: one-off, weekly, monthly or quarterly. Period is the window of time that each run covers. Comparison also has four choices: prior period, same period last year, target or none. Grouping is a dimension to break the numbers out by, or none. Sources lists the connectors used, or says "uploaded file". Notes holds anything the owner clarified.

The Metrics field takes one line per metric, made of a name, a formula and a bracketed data source, such as `[QuickBooks]` or `[HubSpot]`. The bracket is mandatory, because the skill requires every metric to name where its data comes from. Its stated reason is that "a metric without a source is a metric nobody can reproduce next month."